**Invesco's stated purpose in the Invesco for Advisors listing**

The Invesco for Advisors listing in the Claude marketplace includes Invesco's statement of why it exists: to help advisors and their clients succeed by solving investing problems. Invesco gives four forms that this work can take. They are making better-informed portfolio decisions, finding clearer ways to navigate changing markets, strengthening client conversations and relationships, and bringing practical thinking to the challenges of building a successful practice.